**I came across something called Pendo in the Claude marketplace. What does it actually do for Claude?**

It is a connector, meaning an add-on that links Claude to an outside service, in this case Pendo. The listing lives at claude.com/marketplace/plugins/pendo and sums up its purpose as "Connect to Pendo for product and user insights." In practice, the Pendo connector carries product analytics and behavioral data, which is data about what users do in a product, into AI environments. The listing page includes an "Add to Claude" link, which opens in a new tab, for setting the connector up.